**My pull request is already open. Can Claude Code still follow up on it, or does that only happen when Claude opens the PR?**

Claude Code can pick up an existing one. Type `/steward` at the Claude Code prompt, and it starts a watch on a pull request that is already open. A watch is the ongoing work Claude does on a pull request from your session. The difference between the two related commands is the starting point: `/ship` opens the pull request or merge request itself, reviews the change, and then watches it, while `/steward` is for the case where the pull request exists and you want the watch.